**Postmortem: refused tickets marked as finished in a Claude Managed Agents queue worker**

*Summary.* A support team ran each incoming ticket as a turn in a Claude Managed Agents session. Several tickets were closed as complete although the turn had been refused and no work was delivered.

*What the worker saw.* A refusal in Claude Managed Agents ends the turn and leaves the session idle. The report of it comes in the `session.status_idle` event. The worker listened for that event and decided the outcome with this JavaScript function, where `event` is the parsed idle event:

```javascript
function wasRefused(event) {
  return event.stop_details?.type === "refusal";
}
```

*Cause.* The author knew that `stop_details` is `null` on every turn that wasn't refused, and read the rule backwards as well. The rule guarantees that a populated `stop_details` belongs to a refused turn. It doesn't guarantee that a `null` one belongs to a successful turn. On the affected tickets, `stop_reason.type` was the only sign of the refusal, and the function never looked there.

*A fix that was rejected.* One engineer proposed switching the check to `stop_reason.type`. That version has the same flaw in mirror image, because `stop_details.type` can also be the sole indicator. Any check that reads a single field can let a refusal through.

*The fix that shipped.* The worker now reads both fields and treats the turn as refused when either one is `refusal`:

```javascript
function wasRefused(event) {
  return (
    event.stop_reason?.type === "refusal" ||
    event.stop_details?.type === "refusal"
  );
}
```

*Follow-up.* Tickets for which `wasRefused` returns `true` stay open and move to a review list, and the worker no longer treats an idle session as evidence that the turn's task was done.